`values.yaml` for a manual install of Anthropic's MCP tunnel Helm chart (Claude Platform research preview) starts as the chart's defaults:

```bash
helm show values \
  oci://us-docker.pkg.dev/anthropic-public-registry/charts/mcp-tunnel \
  --version 2.1.0 > values.yaml
```

Five keys are then edited, turning setup off and naming the token Secret, the certificate Secret, the tunnel domain and the routes to upstream MCP servers. For the sample MCP server, the route is `echo: http://hello-mcp:9000` instead.

```yaml
setup:
  enabled: false
external:
  tunnelTokenSecretName: mcp-tunnel-token
  serverCertSecretName: mcp-tunnel-cert
gateway:
  config:
    tunnel_domain: YOUR_TUNNEL_DOMAIN_HERE
    routes:
      docs: http://docs-mcp.internal:8080
```